# Decision guide: getting past a critical-path prompt in Claude Code

A critical-path removal is an `rm` or `rmdir` whose target Claude Code recognizes as a protected directory, such as the root or your home directory. Several other commands get the same handling, and the way forward differs for each.

**Is a critical path typed directly in a `-c` script?** Claude Code reads scripts passed with `-c` to `sh`, `bash`, `zsh`, or a similar POSIX shell, so `bash -c 'rm -rf ~'` is recognized. To switch off the check for that case, set `CLAUDE_CODE_DISABLE_INLINE_SHELL_RM_PROMPT=1` in the environment that launches Claude Code.

**Does the reason start with `Dangerous rm operation not ruled out`?** The full reason continues `— the shell may read this command differently than it was parsed`. A removal might be in an unchecked part of the command, even one with no `rm` in it. In `auto` or `bypassPermissions` mode, a denial from this check reads:

```text
This command could not be checked for dangerous rm operations: the shell may read it differently than it was parsed.
```

Three things can't approve such a command:

- a `Bash` or `Bash(*)` allow rule
- sandbox auto-allow mode
- a `PreToolUse` hook returning `"allow"`

Read the command and approve the prompt. If it was denied, run it in your shell.

**Is it the mounted drive prompt?** On macOS, Linux, and WSL, a recursive `rm` on a listed path like `/mnt/c` is handled as a critical-path removal even when an allow rule for `rm` exists. Your permission mode determines whether you get a prompt or a denial. Approve the prompt, or start Claude Code from a shell where `CLAUDE_CODE_DISABLE_MOUNTED_DRIVE_RM_PROMPT` is `1`.